Whether a law school clinic tells clients that it uses AI, and how it tells them, is a decision the clinic makes and documents itself. The authorities to review first are Model Rules of Professional Conduct 1.1 on competence, 1.4 on communication, 1.6 on confidentiality and 5.3 on supervision of nonlawyer assistance, along with ABA Formal Opinion 512 (2024) and any AI guidance from the clinic's state bar. This is the client consent and disclosure precondition of `cold-start-interview`, the setup skill for the `legal-clinic` plugin in Anthropic's anthropics/claude-for-legal repository.